Nothing changed in the bucket, its IAM roles are intact and its KMS key is enabled, yet a wedding-planning assistant's Amazon S3 storage has gone quiet under `slab/`. The only recent event is a new rule from the parent company's cloud team that blocks outside accounts across the whole AWS organization.

That rule is the likely cause. With customer-owned storage for Enterprise Frontier Safeguards (EFS), which is in beta on Claude Platform, Anthropic writes Sealed Safety Data to the bucket, and an AWS organization policy can keep it out. The fix is to add Anthropic's AWS account to that policy.

The developer should press for the change quickly. Anthropic retries writes only for a limited time, and if it can't write for more than about an hour, the Anthropic account team should be told at once.